Using Xero does not make a business Australian, and using QuickBooks does not make it American, so skills in Anthropic's Small Business plugin may never infer a country from a vendor. When locale fields are absent, they pose a single question, "Which country is the business in, and what currency do you invoice in?", and save the reply so it is never asked again. An owner in the middle of a task can postpone the saving; the deliverable still goes ahead on the answer given for that session. These instructions come from the plugin's currency and locale rule, `small-business/shared/currency-and-locale.md`.